A less-thinking system prompt for adaptive thinking, Claude's per-request choice of whether and how long to reason, applies to every turn and reads:

```text
Thinking adds latency and should only be used when it will meaningfully improve answer quality, typically for problems that require multistep reasoning. When in doubt, respond directly.
```

Claude Sonnet 5.6 calls for a different approach. Asking that model for a direct answer can cause mistakes in multistep calculations, so reduce its thinking by starting the conversation with the system prompt text from the Claude Sonnet 5.6 prompting guide.